**I'm writing a parser for `claude agents --json` in Claude Code. Which fields can I count on for every entry?**

Three fields are always present: `cwd`, the working directory; `kind`, which is `interactive` or `background`; and `startedAt`, the start time in Unix milliseconds, not seconds.

Background sessions, the ones that agent view (research preview) lists and that run without needing a terminal, carry two more. `id` is the short ID that `claude attach`, `claude logs` and `claude stop` accept. `state` takes one of five values: `working`, `blocked`, `done`, `failed` or `stopped`. Since `id` and `state` belong to background sessions, check `kind` before your parser reads them.